**Q: Honestly, I get a new feature idea every time I take a shower, and they all seem great. We're mid-MVP. Is there a way to tell which ones deserve attention?**

Anthropic's guide "The Founder's Playbook: Building an AI-Native Startup" expects this, saying that new feature ideas will surely surface during the MVP stage. Its advice is to bring each one to Claude and pressure-test it against a single question: is this genuine signal from users, or is it "founder enthusiasm dressed up as product thinking"? The guide also has founders write a scope document before building, which states what evidence from real users would justify adding something new to the minimum viable product.